Measuring how long each grading pass took in Claude Managed Agents (beta) means pairing the event that ends an evaluation with the one that began it. An early `user.interrupt` breaks the pairing: when an outcome (a task graded against a rubric) is interrupted before evaluation started, `span.outcome_evaluation_end` has an empty string in place of the event ID. Python code that holds the event as a dictionary checks for it first:

```python
if event["outcome_evaluation_start_id"] == "":
    print("interrupted before evaluation started")
```

The field to guard before any lookup is `outcome_evaluation_start_id`.